A market researcher at a manufacturing supplier needs to find companies and the people who work at them, and she has one stray email address she would like to look up. Before starting, she checks which tools are available for finding things rather than for enriching or exporting them.

The FullEnrich plugin in the Claude marketplace lists three search tools and three list tools:

```
search_people
search_companies
search_contact_by_email
list_industries
list_seniorities
list_functions_subfunctions
```

By name, the search tools cover people, companies and a contact's email address, while the list tools cover industries, seniorities, and functions with their subfunctions. Cost differs within this work: FullEnrich's search previews are free, but reverse email lookup consumes credits, so looking up her stray address is a paid action.